**Does a claude.ai Team subscription include Admin API access? IT wants to script user provisioning.**

It doesn't. Anthropic's Admin API, which manages members, workspaces, invites and API keys programmatically, is offered to two organization types: Claude Console organizations and Claude Enterprise organizations. An organization on the claude.ai Team plan falls outside both, so it can't call the API.

Check whether your company runs a Claude Console organization alongside the Team subscription, though. If it does, the Admin API is available for that Console organization, and your scripts can use it there. The Team plan organization itself remains out of reach.